When a Zoom Contact Center integration runs inside the Zoom client, the tools named for it are the Zoom Apps SDK's engagement APIs and engagement events. That pairing comes from the contact-center/web skill of the partner-built Zoom plugin for Claude, found in Anthropic's knowledge-work-plugins GitHub repository. The skill calls this integration mode "Contact Center App in Zoom client."